No claiming-age recommendation is given when the made-up Miller couple's Social Security timing comes up in Anthropic's Claude for Financial Advisors plugin. The prepared talking point instead directs the matter to the planning software, where claiming age "is worth modelling", with each spouse's expected remaining working time among the inputs. The plugin's README assigns judgment, recommendations and advice to the advisor, while Claude gathers, organizes, summarizes, compares and presents information. The response answers the anticipated question "Should we take Social Security at 62?" in `miller-demo.md`, the fictional sample of `/pre-meeting` output.